`"allowed_callers": ["direct"]`, set on Claude's web search tool, turns off dynamic filtering. Dynamic filtering is the feature in which Claude writes and runs code to filter search results before they reach the context window. It comes with `web_search_20260209` and later tool versions, on Claude 4.6 and later models and Claude Mythos Preview.

```json
"allowed_callers": ["direct"]
```

The setting is relevant to data handling. Because they use dynamic filtering, `web_search_20260209` and later versions are by default not eligible for Legacy ZDR, EFS ZDR (both zero data retention arrangements) or HIPAA readiness.